An organization's MCP directory listing is recorded at creation as a draft, and it is recorded again if the organization deletes it. The Claude Compliance API reports both events through `GET /v1/compliance/activities`, each with the listing's tagged ID in `mcp_directory_server_id`. The creation of the draft has the activity type `mcp_directory_server_created`, and the deletion has the activity type `mcp_directory_server_deleted`.